A Claude Code theme preference of the form `custom:<slug>` means a custom theme has been selected. The `<slug>` part identifies the file behind it, because a slug is the theme's filename minus `.json`. For example, the stored value `custom:midnight` corresponds to a file called `midnight.json`. Every custom Claude Code theme is a JSON file of this kind, located in `~/.claude/themes/`.